**Q: When the canva-creator skill has eight designs to make, does it show each one as soon as it's done?**

No. The canva-creator skill, part of Anthropic's Small Business plugin in the anthropics/knowledge-work-plugins repository, tells Claude to generate a batch of Canva designs in parallel. The order it sets is to fire all designs in the current batch at once, poll all the jobs concurrently, export each design once every job is complete, verify them visually, and only then present them.

Its gotchas file, a list of common failure modes, treats the generate-wait-show loop as the wrong approach. In its example, repeating that loop for 8 designs leaves the business owner watching a slow drip for 10 minutes, waiting through one round trip per design instead of one for the batch.